**The `usage` field and its three input token counts**

`usage` is the field of a Messages API response that shows how prompt caching treated the request. It holds three token counts, and their sum covers all the text the app sent:

- `cache_read_input_tokens`: tokens read from the cache
- `cache_creation_input_tokens`: tokens written to the cache
- `input_tokens`: tokens that were not cached

In the Python SDK, this line displays them for a response returned by `client.messages.create()`:

```python
print(response.usage)
```